Fourteen tickets landed in the tracker from a single freight-quote conversation on Claude Fable 5.1. A script files one ticket per warning, and the agent's size cap had removed one photo of a pallet from an early message.

The count reflects how preserved thinking reports. Each `thinking` block's `signature` covers every message before it, so one edit to earlier history makes all later blocks fail the prefix check. With the beta header `thinking-binding-controls-2026-08-01` and no error on the request, each of them gets its own `thinking_mismatch_allowed` entry in `input_transformations`, always with the reason `prefix_binding_mismatch`. File one ticket per conversation, noting the turn where it first broke.

This entry type never appears when the request sets the behavior explicitly:

```json
"thinking": {"type": "adaptive", "block_binding": {"prefix_mismatch_behavior": "drop_block"}}
```